**From SDK Callback to Screen: A Briefing on Video Handling in Zoom Video SDK Linux Apps**

The Zoom Video SDK for Linux can hand an application raw video frames in YUV format. The Zoom plugin's `video-sdk/linux` skill explains how to hold such data safely and describes two GUI templates that display video.

**Holding raw data.** SDK callbacks execute on internal SDK threads and should not carry heavy operations, so lengthy processing is queued. Data kept for that asynchronous use is managed by reference counting. The code first asks `data->CanAddRef()`, then calls `data->AddRef()` ahead of queuing, and calls `data->Release()` after the processing ends.

**Display in the Qt template.** `videosdk-linux-qt-quickstart` is a Qt6/Qt5 cross-platform GUI. It converts YUV to RGB following ITU-R BT.601 and renders with QPainter and QImage. Five components divide the work:

- `QtMainWindow` is the main window and carries the controls.
- `QtVideoWidget` is the widget that shows video.
- `QtVideoRenderer` contains the rendering logic.
- `QtPreviewVideoHandler` handles the user's own preview.
- `QtRemoteVideoHandler` handles remote streams.

The template also plays audio through ALSA, lets the user pick a camera, mic and speaker, and includes a session management UI.

**Display in the GTK template.** `videosdk-linux-gtk-quickstart` stacks three layers. The Zoom Video SDK forms the base, a video processing layer sits above it, and the GTK user interface is uppermost. `VideoDisplayBridge` connects the SDK to `VideoRenderer`, a rendering engine based on SDL2. Camera preview is the job of `PreviewVideoHandler`, and video from remote participants goes to `RemoteVideoRawDataHandler`.